A podcast transcript tagger on Azure Container Apps requests its Microsoft token with the resource value `api://<APP_ID>`. Its developer pasted that same string into the Anthropic settings that decide which tokens are accepted, and now the exchange for Claude credentials is denied.

Those settings are a federation rule in Workload Identity Federation, which matches the claims of a Microsoft Entra token. The rule's `audience` must equal the token's `aud` claim exactly. For v2.0 Entra tokens, `aud` is the client ID of the app registration representing the Claude API audience: the `<APP_ID>` GUID. She should decode a token and copy its exact `aud` into the rule's `match` block:

```json
"match": {
  "audience": "<APP_ID>",
  "claims": {
    "oid": "9f8e7d6c-1a2b-3c4d-5e6f-...",
    "tid": "<TENANT_ID>"
  }
}
```

The code that fetches the managed identity token keeps using `api://<APP_ID>` as its resource value.